Mei wants Claude to follow her company's coding standards without losing the instructions that Claude Code already has built in. Claude Code Action v1.0 offers two similar flags in its `claude_args` input, and they behave differently. `--system-prompt` replaces the entire default system prompt. `--append-system-prompt` adds text to the default system prompt and keeps Claude Code's built-in prompt, so it is the one she needs.

Her v0.x workflow had `custom_instructions: "Follow our coding standards"`. That deprecated input migrates to `--append-system-prompt`, because appending matches the v0 behavior:

```yaml
- uses: anthropics/claude-code-action@v1
  with:
    anthropic_api_key: ${{ secrets.ANTHROPIC_API_KEY }}
    claude_args: |
      --append-system-prompt "Follow our coding standards"
```

Had she written `--system-prompt "Follow our coding standards"`, that one sentence would have taken the place of the whole default prompt.